Position `A`, the last cache hit in a Claude API request that mixes prompt cache lifetimes (TTLs), sets how many tokens are billed as cache reads. One kind of hit is excluded from it. When the matched entry was cached with a 5-minute TTL and a 1-hour `cache_control` block later in the prompt is a cache miss, that match is not counted. `A` then rests on the last hit that does count, or is 0 if there is none.